**Which token manages federation issuers in the Claude API?**

An administrator who holds only an Admin API key cannot use it to manage federation issuers, because the Claude API does not accept that key type for them. The credential that works is an OAuth access token scoped to `org:admin`. There are two ways to obtain one: run `ant auth login --scope org:admin`, or get it through a workload identity federation rule. This requirement covers every Organization endpoint under the following path:

```
/v1/organizations/federation_issuers
```